One Sonnet executor is out of reach for a Sonnet advisor that covers the other three. With Claude's advisor tool, in beta on the Claude API, Claude Sonnet 4.6, Sonnet 5 and Sonnet 5.5 can all consult this advisor while executing a task, but Claude Sonnet 5.6 cannot, and trying that pair returns a `400 invalid_request_error`. The same advisor is valid for Claude Haiku 4.5, Haiku 5.5, Opus 4.6, Opus 4.7 and Opus 4.8 executors. It is Claude Sonnet 5.5, set as `claude-sonnet-5-5` in the tool definition's `model` field.